**A colleague told me every Claude Enterprise org has to enable usage credits before it can use the Spend Limits API. True?**

Only for one kind of plan. On a usage-based Enterprise plan, there is no usage credits setup to do. On a seat-based Enterprise plan, usage credits must be turned on, and you do that in claude.ai Organization settings at https://claude.ai/admin-settings/usage. The toggle appears under one of two labels: **Turn on usage credits** or **Enable extra usage**.

If you find you can't switch it on, ask your primary owner, an organization owner, or your Anthropic account team. Unsure which plan type you have? The support article "How am I billed for my Enterprise plan?" explains how to tell usage-based from seat-based.